**First time setting this up, so bear with me: I made a `GITHUB_TOKEN` environment variable credential for `api.github.com` on our self-hosted Claude Managed Agents server. What should success look like?**

Start a session with the vault that holds the credential, then ask the agent to run these two commands:

```bash
printenv GITHUB_TOKEN
curl -sS -H "Authorization: Bearer $GITHUB_TOKEN" https://api.github.com/user
```

The first should print a placeholder that begins with `cma_ph_`, which shows that the sandbox doesn't hold the token itself. The second should print the profile of the GitHub account that owns the token. Together they confirm that the egress gateway, the proxy between sandboxes and the internet, replaced the placeholder with the token on the way out. A `403` error from the gateway means the host isn't in the server's `egress.allowed_hostnames` list.